The `verify` skill lives at `computer-use-demo/.claude/skills/verify/SKILL.md` in Anthropic's claude-quickstarts repository on GitHub. It tells Claude how to check a change to the computer use demo end-to-end: build the demo's Docker image, run it as a container, and drive the Streamlit app inside that container headlessly with Playwright, a browser automation library. The skill states that "`pytest`, `ruff`, and `pyright` are CI's job, not evidence," so passing those tools does not count as showing that a change works.